Getting a Claude Desktop deployment's audit events into a zipped CSV file takes the Owner or Primary Owner role and two steps in the Enterprise Admin Console. The second step is picking a date range that falls inside the past 180 days and clicking **Export**, after which an email brings a download link valid for 24 hours. The first step is opening **Organization settings > Desktop 3P > Telemetry & updates**, finding the **Compliance** heading, and clicking **Export logs**.